**When is a self-created tunnel CA due for replacement?**

The deadline arrives before the expiry date. For a Claude Enterprise MCP tunnel whose certificate authority (CA) you generated for the setup component to use, replace the CA while more than 90 days of validity remain. Waiting until 60 days are left, for instance, is past that point. The full term is 5 years, which the creation command expresses as 1825 days. These figures belong to the certificate option named "Your own CA".